**Q: My Zoom app on Windows only posts announcements to meeting chat and never reads replies. I think I can skip writing a listener class. True?**

True. The partner-built Zoom plugin's Windows Meeting SDK guide, in Anthropic's knowledge-work-plugins repository, says that some features work without an event listener, and send-only chat is its example. `SetEvent()`, the method that registers a listener for callbacks, is not needed on `IMeetingChatController` when the app only sends messages with `SendChatTo()` and does not receive them:

```cpp
IMeetingChatController* chatCtrl = meetingService->GetMeetingChatController();
chatCtrl->SendChatTo(L"everyone", L"Hello");
```

The condition is that the app only sends. In the same guide, a bot that responds to chat commands does register a listener with `SetEvent()`.